**An always-on TypeScript worker for a self-hosted sandbox**

In Claude Managed Agents, a self-hosted environment keeps the agent loop on Anthropic's orchestration layer while tools execute on infrastructure you control. The process that polls for work and runs the tools is the worker, and the TypeScript SDK provides it as `EnvironmentWorker`, a beta helper.

```typescript
import Anthropic from "@anthropic-ai/sdk";
import { EnvironmentWorker } from "@anthropic-ai/sdk/helpers/beta/environments";

const environmentKey = process.env.ANTHROPIC_ENVIRONMENT_KEY!;
const environmentId = process.env.ANTHROPIC_ENVIRONMENT_ID!;
const client = new Anthropic({ authToken: environmentKey });
const ctrl = new AbortController();
process.once("SIGTERM", () => ctrl.abort());
process.once("SIGINT", () => ctrl.abort());

await new EnvironmentWorker({
  client,
  environmentId,
  environmentKey,
  workdir: "/workspace",
  signal: ctrl.signal
}).run();
```

The environment key appears twice: as the client's `authToken` and as the worker's `environmentKey` option. Both it and the environment ID are read from environment variables. `.run()` loops until cancelled, so the program needs a way to cancel it. An `AbortController` does that job: its signal goes to the worker through `signal`, and one-time handlers for SIGTERM and SIGINT call `abort()`.

Check the machine before starting this program. Bash must exist at exactly `/bin/bash`, because the SDK helpers do not search `PATH` for it. A TypeScript worker also needs Node.js 22+ and must find `unzip` and `tar` on `PATH`. The Python and Go SDKs extract archives with their standard libraries and do not need those two programs.

As written, the worker serves the built-in toolset, which is the default. Adding or replacing tools takes a lower-level route: create an `AgentToolContext`, obtain tools from `betaAgentToolset(env)` (`beta_agent_toolset(env)` in Python), and hand them to `tool_runner()`.